While a customer waits for an answer, a support agent may be hunting through documentation and disparate applications, and Anthropic's case study says this search takes up significant agent time. Two problems are involved: agents must resolve complex requests efficiently without losing quality, and end-customers need immediate answers with no long wait. Amazon Q in Connect, the assistant Amazon Connect powers with Claude, addresses both.